**Python cost-tracking script for the Claude Code status line**

The Python cost-tracking example displays model, estimated session cost and duration in the status line, the script-driven bar at the bottom of Claude Code. `json.load(sys.stdin)` parses the session JSON that Claude Code sends. Chained `.get()` calls with defaults cover missing keys, and the trailing `or 0` covers null values. An f-string formats the cost to two decimals with `{cost:.2f}`.

```python
#!/usr/bin/env python3
import json, sys

data = json.load(sys.stdin)
model = data['model']['display_name']
cost = data.get('cost', {}).get('total_cost_usd', 0) or 0
duration_ms = data.get('cost', {}).get('total_duration_ms', 0) or 0

duration_sec = duration_ms // 1000
mins, secs = duration_sec // 60, duration_sec % 60

print(f"[{model}] 💰 ${cost:.2f} | ⏱️ {mins}m {secs}s")
```